**In C#, which Claude Managed Agents event gives me a workflow run's title and its list of stages? I want to label a sidebar.**

Read them from `workflow_run.created`. The stages are called phases, and the event lists the ones declared for the run in `Phases`. It also includes `Name`, `Description` and `WorkflowRunID`. Go uses those same four spellings. The underlying field names are `phases`, `name`, `description` and `workflow_run_id`; Java calls the ID `workflowRunId` and PHP calls it `workflowRunID`.

One prerequisite applies: `workflow_run.*` events, this one included, arrive on the session's stream when the session's agent has dynamic workflows turned on. Creation doesn't mean the run has started, which `workflow_run.status_running` reports. Managed Agents is in beta under the header `managed-agents-2026-04-01`.